# Memo to the billing team: what compaction changes in our cost reports

Our chat product now uses threshold compaction, a beta feature of the Claude Messages API (header `compact-2026-01-12`) that replaces older conversation with a summary when input tokens reach a trigger. Please adjust the monthly report in the following ways.

First, add summaries as a cost. Producing one takes an additional sampling step, which is billed and also draws on our rate limits.

Second, change the fields that the report reads. The top-level `usage.input_tokens` and `usage.output_tokens` total only the non-compaction iterations. The full count comes from adding every entry in `usage.iterations`:

| Entry | Input tokens | Output tokens |
|---|---|---|
| `compaction` iteration | 180,000 | 3,500 |
| `message` iteration | 23,000 | 1,000 |
| Top-level fields | 23,000 | 1,000 |
| Sum of iterations | 203,000 | 4,500 |

Third, expect the gap on some requests only. A `compaction` entry appears when a request triggers a new compaction. The later requests that carry the existing `compaction` block forward pay no further compaction cost, and their top-level numbers are correct as reported.

Fourth, watch for prompt cache writes after each compaction. A fresh summary is new content and has to be written to the cache. Unless the request has an extra breakpoint, the cached system prompt is invalidated too and is re-cached together with the summary. Engineering has placed a `cache_control` breakpoint at the end of our system prompt, so it continues to be read from cache through repeated compactions, and the summary is the only new cache entry.